Four documents of roughly 27,000 tokens apiece became one note of about 2,999 tokens in the first session of the Claude Cookbook's memory demo, part of its context engineering notebook published in March 2026. The research agent read reviews of four model organisms used in aging research and put its comparison in one Markdown file rather than several. It stored that file at `/memories/aging_model_organisms_comparison.md` through the Claude API's client-side memory tool, `memory_20250818`, using the tool's `create` command.